A platform engineer wants a fresh start on an MCP tunnel that was set up in a hurry. Her idea is to shut it down, create a new one, and get the same address back so that the configuration files pointing at it need no edits.

That plan does not work with the Claude Tunnels API. When a tunnel is archived with `POST /v1/tunnels/{tunnel_id}/archive`, its hostname is retired and never re-allocated. Neither her replacement tunnel nor any other tunnel will receive that hostname, and the archival itself is irreversible.

She lists every file that mentions the old hostname before archiving and schedules the updates. The request needs the `anthropic-beta: mcp-tunnels-2026-06-22` header, because the Tunnels API is in research preview, where it may change without a deprecation period.